**Error or drop: how the Claude API treats an unusable thinking block**

On Claude models with preserved thinking, a thinking block returned from an earlier turn carries up to three ties. It is tied to what preceded it, meaning `system`, `tools` and every earlier message. It is tied to the model, since each model reads only some other models' blocks. For some models it is also tied to an account. Breaking the first tie and breaking the second have very different results.

The first tie is enforced by the prefix check. Editing the system prompt, altering the tool list or rewriting an older message makes later thinking blocks fail that check, and the request can be rejected with a 400 error such as `The block is bound to a different conversation`. The safe pattern is a history that only grows. The `prefix_mismatch_behavior` setting decides what happens on a failure: a 400 error, or the API drops the failing blocks. The second option avoids the error, but dropping thinking has a cost.

A model mismatch is gentler. A block that the new model can't use never produces an error. The API drops it for that request without billing it, and Claude replies without that reasoning. Sending Claude Fable 5.1's blocks to Claude Opus 5.5 has this result.

Because the drop raises no error, the two models should be looked up before a planned switch to see whether the target reads the original model's blocks. Moving to a more capable model doesn't guarantee that it does. A switch can still fail for a separate reason: if the request uses a thinking type that the new model doesn't accept, the API returns a 400 error.